**Who resolved, reopened or removed a Claude Security finding**

A Claude Security finding can be resolved or reopened without any person acting, since automated Claude Security processes make these changes too. Anthropic's Compliance API shows such a process as a system actor, and the actor's `service` field identifies it by name. Whether a user or a process did it, resolving and reopening are both logged as `claude_security_finding_updated`. Permanent deletion of a finding by a user has its own activity type, `claude_security_finding_deleted`.